A developer at a university help desk, Tomás, has been asked to put an automated assistant inside Zoom chat so that staff can get quick answers about printers and passwords. He is unsure whose identity the assistant should act under, and what he needs to switch on before it works.

This is a job for Zoom's Chatbot API. The Zoom plugin for Claude, a partner-built plugin in the anthropics/knowledge-work-plugins repository on GitHub, addresses it in the scopes reference of its team-chat skill. According to that reference, the Chatbot feature uses bot credentials, and typical setup includes two things:

1. Enabling the Chatbot feature.
2. Using the bot token.

For the Team Chat API, the same reference lists scopes, the named permissions an app requests, such as `chat_message:write`. Its Chatbot entry names no scopes and describes the credentials and setup instead, so Tomás begins there.